The PDF.net plugin for Claude generates new PDFs from a prompt, so it is not limited to working on files that already exist. Its Claude marketplace listing names three kinds of document as examples: invoices, contracts and proposals. The user writes the request in the chat with Claude, and the result is a new PDF. Among the plugin's tools is one named `generate_pdf_document`.